**Help desk exchange: "Why was my spreadsheet refused?"**

*A member of a Claude Enterprise organization writes to an administrator. The organization enforces Inference hooks, so its AI security server allows or denies prompts and, with **Check files** (beta) on, uploads.*

**Member:** My upload failed with two paragraphs of text. Who wrote them?

```text
This file matches a blocked label.

Ask the IT desk if you need an exception.
```

**Administrator:** Two different authors. The first part is the `deny_reason` that our server sent for that one request, shown when it supplies one. After a blank line comes our **Custom blocked prompt message**, up to 500 characters that get appended to denials of requests and files. Had we left it empty, a built-in default would have pointed you to your administrators. We could also switch it off and show only the `deny_reason`.

**Member:** A teammate uploaded a larger file without trouble.

**Administrator:** She holds a custom role that we excluded, and her account is set to **Custom roles**. Both are required. Her interactive sessions are left out of inspection, her files get no check, and our file size limit doesn't apply to her.

**Member:** Can you exclude the built-in **User** role, then?

**Administrator:** No. The selector offers only custom roles that we created. Assigning you the excluded role wouldn't help either while you are set to **User**.

**Member:** Is the server broken, or refusing everyone?

**Administrator:** The settings page shows **Endpoint status** as Healthy; the alternatives are Tripped, Not enforcing, and Not configured, which appears before an endpoint is saved. **Block rate**, the denied share of our server's verdicts, is low. We see it because our rollout percentage is under 100. Your file got a real deny verdict.